**Four runs at $15 each under a $20 setting**

A Claude Managed Agents (beta) deployment starts four sessions, and each consumes $15 at list rates. Together they have spent $60, yet none of them pauses, even though the deployment was configured with `"max_list_cost": {"amount": "2000", "currency": "USD"}`, which is $20 in cents. No single run reached $20, and runs are measured separately. This is how a deployment budget works: the cap is copied onto each session as it starts, making it a per-run limit that says nothing about the deployment's total.